`view-pdf` is the skill included in the PDF Viewer plugin for Claude, and it is described as an interactive PDF viewer. Its description says to use it when the user wants to open, show, or view a PDF and collaborate on it visually. The kinds of visual collaboration it names are annotating, highlighting, stamping, filling form fields, placing a signature or initials, and reviewing markup.